Adding new capabilities or scaling existing ones later is easier when modularity and scalability were designed in at the outset. That recommendation comes paired with two others for anyone weighing a system of multiple coordinated agents: state the goal clearly first, and build nothing more complicated than the requirements demand. The advice on multi-agent implementation is from Anthropic's guide "Building Effective AI Agents," in its chapter on common architecture patterns.